Yuki leads a small studio that localizes games, and she experimented with having several agents work together on Amazon Bedrock. She now has two questions: which kinds of orchestration she can switch to, and how to drop the setup if the experiment ends.

Both answers lie in the `multiagent` parameter, the multiagent orchestration configuration, of the beta Update Agent endpoint in Claude Managed Agents on Amazon Bedrock (`POST /anthropic/v1/agents/{agent_id}`). Amazon Bedrock supports only the `coordinator` type, and a request with any other type fails with a 400 error. A value sent in `multiagent` fully replaces the stored configuration, and omitting the parameter preserves it.

To remove the configuration, Yuki sends null:

```json
{"multiagent": null}
```